A support team lead at a software company has already located the Slack conversation where a customer's bug was raised. Searching is finished. What she needs now is to go through the channel, follow the replies, learn who the engineer answering is, and then post a response.

Apart from its search tools and its canvas tools, the Slack connector for Claude includes four tools that fit these steps:

```
slack_read_channel
slack_read_thread
slack_read_user_profile
slack_send_message
```

The first three are read tools. `slack_read_channel` reads a channel, `slack_read_thread` reads a thread, and `slack_read_user_profile` reads a user's profile, which speaks to her question about the engineer. The fourth, `slack_send_message`, is the connector's tool for sending messages and handles the response. All four appear in the tool list on the Slack connector's page in the Claude marketplace.